With AWS credentials in hand, a Managed Agents session resource is deleted by a signed DELETE request. In curl, `--aws-sigv4` names the region and `aws-external-anthropic`, `--user` supplies the access key ID and secret, `x-amz-security-token` carries the session token, and `anthropic-workspace-id` carries the workspace.

```bash
curl https://aws-external-anthropic.$AWS_REGION.api.aws/v1/sessions/$SESSION_ID/resources/$RESOURCE_ID \
    -X DELETE \
    -H 'anthropic-version: 2026-10-21' \
    -H 'anthropic-beta: managed-agents-2026-04-01' \
    --aws-sigv4 "aws:amz:$AWS_REGION:aws-external-anthropic" \
    --user "$AWS_ACCESS_KEY_ID:$AWS_SECRET_ACCESS_KEY" \
    -H "x-amz-security-token: $AWS_SESSION_TOKEN" \
    -H "anthropic-workspace-id: $ANTHROPIC_AWS_WORKSPACE_ID"
```

This is the Claude Platform on AWS form of the beta Delete Session Resource call.